**Q: We've got a deploy runbook and a review checklist that change whenever the service changes. For Claude Managed Agents, should these be uploaded somewhere or just live in the repo?**

Keep them in the repo, as repository skills under `.claude/skills/<name>/SKILL.md`, the same convention Claude Code uses. A session that mounts the GitHub repository discovers them at start, with no upload to the Skills API.

This option fits any skill that belongs with the code: build and test conventions, review checklists, deploy runbooks, or whatever a pull request should change together with the code it describes. Anyone who clones the repository, person or agent, gets identical instructions. Discovery works only on Anthropic-hosted (`anthropic_cloud`) environments, not self-hosted sandboxes, in the `managed-agents-2026-04-01` beta.